**Briefing: Feature Flags and Experiments Through the PostHog Connector for Claude**

**Scope.** The Claude marketplace listing for the PostHog connector says users can control feature flags and can run and monitor experiments. These two capabilities sit within a longer set of claims in the listing, which also covers building and managing dashboards and insights, creating and analyzing surveys, tracking errors, exploring logs, and monitoring LLM costs.

**Feature flag tools.** Five tools are listed for flags:

1. `create-feature-flag`
2. `feature-flag-get-definition`
3. `feature-flag-get-all`
4. `update-feature-flag`
5. `delete-feature-flag`

Their names follow two patterns. The create, update and delete tools put the verb first. The two "get" tools put the noun first, starting with `feature-flag-`.

**Experiment tools.** Four tools are listed for experiments:

1. `experiment-create`
2. `experiment-get`
3. `experiment-get-all`
4. `experiment-results-get`

Every one of these begins with `experiment-`, so the create tool reads `experiment-create`, the reverse of the word order in `create-feature-flag`.

**Differences between the groups.** Both groups include a create tool, a "get all" tool, and one more retrieval tool named with "get" (`feature-flag-get-definition` for flags, `experiment-get` for experiments). The flag group adds update and delete tools, and no update or delete tool appears among the four experiment names. The experiment group has `experiment-results-get`, which has no counterpart among the five flag names.